When a mention in Slack starts a Claude Tag session, the owner of that session is Claude's agent and not a person. This ownership affects what appears in results from the Compliance API, which returns Claude Tag transcripts in a beta for Claude Enterprise organizations announced November 3, 2026. Anthropic notes that mention-started sessions are missing from any list that has been filtered by `user_ids[]`.